Ines, a tester for a tutoring company, has to write down where the tutor's own picture should appear among the students' pictures, and how the rest are ordered.

In the grid layout of the Zoom plugin's Windows Video SDK example, done by `VideoCanvasManager::UpdateLayout()`, the self video takes the top-left cell. A counter named `index` starts at 0, and the self window is placed first when it exists. Remote videos follow, with `index` rising by one for each. Every window's cell comes from `row = index / cols` and `col = index % cols`, where `cols` is the number of columns.

```cpp
int row = index / cols;
int col = index % cols;
SetWindowPos(hwnd, NULL,
             col * cellWidth, row * cellHeight,
             cellWidth, cellHeight,
             SWP_NOZORDER);
index++;
```

`SetWindowPos`, called with the `SWP_NOZORDER` flag, sets position and size together. With three columns, index 3 lands in row 1, column 0.